"Can my agent get an action of my own, next to the shell and file commands?" asks an engineer whose marina-booking product needs a berth-availability lookup. Her Claude Managed Agents sessions use a self-hosted environment, where tool execution happens in her own container, and she currently runs `EnvironmentWorker`, the SDK class that polls for work and executes tools. By default it runs the built-in toolset.

Adding or replacing tools means dropping one level in the SDK. She creates an `AgentToolContext(workdir=, client=, session_id=)`, then builds tools from that context with `beta_agent_toolset(env)` in Python or `betaAgentToolset(env)` in TypeScript, and passes the resulting tools to the lower-level `tool_runner()`. Supplying `client` and `session_id` also lets the context download the agent's skills. If she later sets `auto` or `always_ask` on the berth tool, she upgrades the SDK serving it first.